**Lookup by file extension: qPCR, separation, flow and solution analysis parsers**

The instrument-data-to-allotrope skill, in the Bio-Research plugin of Anthropic's knowledge-work-plugins repository, converts instrument data to Allotrope format. Its reference sorts instruments with native parsers in the allotropy library into nine categories and gives each instrument's file types and Vendor enum value, the identifier for its parser. Four categories are cell counting, UV-Vis spectrophotometry, plate readers and ELISA/immunoassay. The other five, qPCR/PCR, chromatography (HPLC, LC), electrophoresis, flow cytometry and solution analysis, are regrouped here by extension.

**.xml** files come from three listed systems. Two are chromatography software, Waters Empower (`WATERS_EMPOWER`) and Thermo Fisher Chromeleon (`THERMO_FISHER_CHROMELEON`). The third is BD Biosciences FACSDiva (`BD_BIOSCIENCES_FACSDIVA`) for flow cytometry.

**.wsp** belongs to the other flow cytometry entry, FlowJo (`FLOWJO`).

**.csv alone** is listed for Agilent ChemStation (`AGILENT_CHEMSTATION`) in chromatography, for both electrophoresis instruments, Agilent TapeStation (`AGILENT_TAPESTATION`) and PerkinElmer LabChip (`PERKIN_ELMER_LABCHIP`), and for Beckman Coulter Biomek (`BECKMAN_COULTER_BIOMEK`) under solution analysis.

**.xlsx alone** is listed for Applied Biosystems QuantStudio (`APPBIO_QUANTSTUDIO`) in qPCR/PCR and for Roche Cedex BioHT (`ROCHE_CEDEX_BIOHT`) in solution analysis.

**Either .csv or .xlsx** works for two qPCR/PCR entries: Applied Biosystems QuantStudio Design & Analysis (`APPBIO_QUANTSTUDIO_DESIGNANALYSIS`) and Bio-Rad CFX Maestro (`BIORAD_CFX_MAESTRO`).

**.txt** is the file type for Roche LightCycler (`ROCHE_LIGHTCYCLER`), the remaining qPCR/PCR instrument.